**Q: What does the Zoom Contact Center queue write scope let an admin app change?**

According to the classic OAuth scopes reference in the Zoom plugin for Claude, `contact_center_queue:write:admin` ("Manage your contact center queue information") covers creating, updating and deleting queues, including Batch create queues with a template and Batch delete queues.

It handles assigning and unassigning queue agents, supervisors, teams, dispositions and disposition sets. Updating a queue's operating hours and interrupt settings, assigning and removing inbox access queues, and scheduling a callback on a queue fall under it too. Two further APIs are associated with the scope: Create business hours and Create a closure set.